**Q: I'm writing handlers for the Claude Messages API's computer toolset and have two left, keyboard text entry and triple-clicking. What should each one do, and where does the click land when no position is given?**

Text entry is the `type` action. Its input, `ComputerTypeInput`, has a `text` string, and the action types that string on the keyboard:

```json
{ "text": "hello world" }
```

Triple-clicking is the `triple_click` action, with the input type `ComputerTripleClickInput`. It triple-clicks the left mouse button at the specified (x, y) pixel coordinate. If `coordinate` is omitted, the click happens at the current cursor position. Both actions come in `tool_use` blocks with `toolset_name: "computer"`, and their `name` values are `"type"` and `"triple_click"`.